**If I ask Claude what someone on my team shipped last week, where could Windmill HR get that information?**

The relevant feature is AI recaps. In Windmill, these are weekly AI-generated summaries of each employee's work, surfaced automatically from connected work tools. The Windmill HR connector for Claude can pull those recaps into your conversation. The listing even suggests a prompt along these lines: "What did Marcus ship last week?" AI recaps are also part of the context the connector gathers when you draft a performance review, alongside feedback and 1:1 notes.